Configuration and Network requirements are two separate reference topics for an MCP tunnel in Claude Enterprise. Configuration covers proxy settings and chart values. Network requirements covers hostnames, ports, and forward proxy settings. The word "proxy" appears in both, so note the split: forward proxy settings belong to the network requirements, alongside the hostnames and ports, while proxy settings are grouped with chart values under configuration.